**Choosing several values for one tool argument in the terminal**

Some Model Context Protocol tools take an array of choices, written in the input schema as `type: "array"` with `items.enum`. To fill one in, open the field with **Enter**, move with **Up**/**Down**, switch each value on or off with **Space**, then save with **Enter**. Limits from `minItems` and `maxItems` stay visible during editing and get validated before the call goes out. This is the multi-select field in the schema-generated form that the MCP Inspector TUI opens when you press **Enter** on a tool.